**I run a small engineering team and I'm trying to work out what Claude is supposed to do for us beyond writing code. Does Anthropic spell out the uses anywhere?**

It does. On its coding solutions page (claude.com/solutions/coding), under the heading "Scale coding impact, not overhead," Anthropic lists four kinds of work. The first is writing, testing and debugging complex software. The second is analyzing codebases with what Anthropic calls "expert-level reasoning," done via GitHub integration. Third, teams can delegate development tasks to Claude through computer use. Finally, Anthropic says teams can "fast-track smarter engineering decisions in a shared workspace." By Anthropic's account, then, writing code is one part of a list that also covers codebase analysis, handing off tasks and team decision-making.